The output limit, `max_tokens`, is more likely to be used up completely when Claude runs adaptive thinking at `high` effort and higher. Adaptive thinking means Claude determines for each request how long to think, and effort is the setting for how readily it does so. Leave room in the limit at `high`, `xhigh`, and `max`. At `max`, thinking has no limit on length apart from `max_tokens`.